Keeping federated Claude API access as narrow as a Google Cloud use case allows takes up to four checks on the identity token. The service account's numeric ID is matched exactly (`claims.sub`), its readable address is pinned (`claims.email`), and the requested audience is pinned (`audience`). Google Kubernetes Engine (GKE) workloads using `format=full` tokens add a `condition` on the project, such as `claims.google.compute_engine.project_id == "my-project"`. In Workload Identity Federation, the part of the Anthropic federation rule to tighten this way is its `match` block.